**A manual Sign in with Claude signature verifier, described as states and exits**

An app with no library to select the signing key verifies Sign in with Claude ID tokens itself. The procedure can be modeled as a short chain of states. It reads two header values: `alg` names the signing algorithm and `kid` names the signing key. Sign in with Claude is in beta, so details can change.

| State | Action | Next |
| --- | --- | --- |
| Load | Fetch keys from the `jwks_uri` in the discovery document. | Algorithm |
| Algorithm | Compare `alg` with the **ID token signing algorithm** on the app's **Settings** tab in the Claude Console. | Same: Select. Different: reject. |
| Select | Look for the key whose `kid` and `alg` match the header. | Found: Verify. Missing: Reload. |
| Reload | Fetch the keys again and repeat the match. | Found: Verify. Missing: reject. |
| Verify | Check the signature with that key, using a cryptography library for your language. | Passes: Claims. |
| Claims | Check the ID token's claims. | Outside the signature check. |

The Reload state exists because the signing keys rotate. A miss against the first set of keys leads to a new fetch, and a miss against the new set ends in rejection.

The Algorithm state has one temporary variation. A switch of the app from ES256 to RS256 takes effect within 2 minutes, and until it does, a token might be signed with either algorithm. The verifier accepts ES256 and RS256 during the switch, whereas a library limited to one algorithm might reject a sign-in in that time.